Events from a stretch when the Compliance API was disabled are hidden for that stretch, not lost. An organization can't read them while the API is off, but Anthropic goes on recording human access to its covered content. Re-enabling the API makes the Activity Feed return those records as `anthropic_access` activities. The feature that produces them, and whose recording is independent of the Compliance API setting, is Access Transparency.